Names, dates and amounts change each time a business routine is run, but the order of its steps stays the same. A reusable skill built from a single worked case has to reflect that split, or it fits only the one case it was copied from. For this reason Claude is instructed not to hardcode the example when writing a new skill for an owner. That instruction belongs to the `build-agent` skill, which Anthropic ships in its Small Business plugin for turning hand-done tasks into named skills.